A startup building a meeting-notes summarizer on Claude Platform wants the smallest storage setup it can get away with. The lead developer asks which data has to sit in a bucket the startup owns and which is left to choice.

On Claude Platform, the Enterprise Frontier Safeguards (EFS) beta draws the line by data category. Customer-owned storage, a bucket in the customer's own cloud account, is required for Sealed Safety Data: prompts, responses, and model reasoning encrypted in Anthropic's format. It is optional for Transcripts, which are readable copies of a prompt and response, and for Safety Cases, which the customer's team reviews.

The startup therefore needs a bucket for Sealed Safety Data and can decide separately about the other two. This option is specific to Claude Platform; Claude Models on Google Cloud (Anthropic managed) requires the bucket for all of them.